A longtime Vim user who works in Ghostty tries Claude Code. He does not want to edit terminal configuration files for a key combination, and he misses his usual editing keys when composing prompts.

Claude Code 2.1.0 made Shift+Enter work out of the box in iTerm2, WezTerm, Ghostty and Kitty without modifying terminal configs, so his terminal is covered. The release also added Vim motions: `;` and `,` repeat f/F/t/T motions, the `y` operator yanks with `yy`/`Y`, and `p`/`P` paste. `>>` and `<<` indent and dedent, and `J` joins lines. The new text objects are:

```
iw aw iW aW i" a" i' a' i( a( i[ a[ i{ a{
```